**Asking `claude-opus-5-6` to run a tool that lives in your network**

Suppose a `hello` tool runs on a private Model Context Protocol (MCP) server exposed by an MCP tunnel on Claude Platform (research preview). A Python Messages API request needs the tunneled URL under a name, that same name repeated in an `mcp_toolset` tool's `mcp_server_name`, and the MCP connector beta. The method that takes them is `client.beta.messages.create`:

```python
import anthropic

client = anthropic.Anthropic()

response = client.beta.messages.create(
    model="claude-opus-5-6",
    max_tokens=1000,
    messages=[{"role": "user", "content": "Use the hello tool to greet tunnel."}],
    mcp_servers=[
        {"type": "url", "url": "https://echo.YOUR_TUNNEL_DOMAIN_HERE/mcp", "name": "echo"}
    ],
    tools=[{"type": "mcp_toolset", "mcp_server_name": "echo"}],
    betas=["mcp-client-2025-11-20"],
)
```